# Decision guide: is on-demand compaction the right fit?

On-demand compaction is a beta feature of the Claude API (header `compact-2026-09-04`). Your application picks the moment, sends `compaction: {"type": "summarize"}`, and gets back a signed `compaction` block summarizing the conversation. Answer these questions before adopting it.

**Does your model offer it?**
Ask the Models API. Include the `compact-2026-09-04` beta header in the call and inspect the model's `capabilities.compaction`. A compaction request requires a model that supports the feature.

**Who should remove the summarized messages?**
This is where on-demand and threshold compaction part ways. With threshold compaction, the block sits after the messages it summarizes, and the API discards them for you. With on-demand compaction, the block goes at the front of `messages` and your code deletes the summarized messages. History-handling code written for one kind is therefore wrong for the other.

**Do your requests carry `context_management` or output controls?**
A single request can't hold both `context_management` and on-demand compaction. The compaction request also has to go without `stop_sequences`, `output_config.format`, and a `tool_choice` of type `any` or `tool`; the API rejects them because they would accomplish nothing during summarization. Plan a separate parameter set for the compaction call.

**Does your model have preserved thinking?**
If so, errors in rewriting the history cost more. A request that lacks the block invalidates the thinking produced since the block replaced the messages, and the earlier thinking too unless you resend the full history. A request that still contains summarized messages invalidates the thinking in those messages and in what comes after them.

Choose on-demand compaction when you want your code to decide the timing and that code can reliably rewrite the history.